The MuuMuu Domain plugin by GMO Pepabo reaches the Muumuu Domain registration service through a remote MCP server. According to GMO Pepabo, this connection lets users securely integrate with external AI applications. The company also says that domain operations which were previously done in the service's management screen can be completed inside an AI workflow.